A graduate student maintains the analysis code for her lab. She has installed a plugin that reviews her project memory files, but she can't find a slash command for the review and wonders what to type.

In Anthropic's CLAUDE.md Management Plugin, the audit is handled by a skill called `claude-md-improver`, and it is invoked with ordinary language. The plugin's README gives two sample requests:

```
"audit my CLAUDE.md files"
"check if my CLAUDE.md is up to date"
```

Either one asks the skill to audit her CLAUDE.md files against the current state of the codebase. As for what comes back, the README's example shows the improver giving quality scores and recommended updates. The slash command in this plugin, `/revise-claude-md`, is a separate tool that captures learnings from the current session.